**Claude reports HTTP 502 and "injection failed" for a Google connector**

A sales operations manager asks Claude in a channel for tomorrow's meetings. Claude reports HTTP 502 with a reason that begins:

```text
injection failed ("Google Workspace")
```

`Google Workspace` is the name that her admin gave the Claude Tag service-account connector. The general form is `injection failed ("<connection name>")`. The admin had recently added a scope to the connector for calendar access.

This error is what Claude reports when the service account's domain-wide delegation entry is missing one of the requested scopes, because Google then refuses the token request. The admin opens that entry in the Google Admin console, compares it with the connector's **Scopes** field, and adds the scope that is absent. For a connector whose **Scopes** field is empty, the entry must list `https://www.googleapis.com/auth/cloud-platform`.